**Q: Our channel has a repo granted, so Claude Tag already has the code loaded, right? Can I just ask "how does retry work?"**

A grant gives Claude permission to use the repository in that Slack channel, but it doesn't check the code out ahead of time. Every Claude Tag session begins with no repositories checked out, and Claude clones one when your request names it. Put the repository name in your first message, like this:

```text
@Claude in acme/data-pipeline, how does the export retry logic decide when to give up?
```

The `in acme/data-pipeline` part tells the session what to clone. Make that prefix a habit for the opening message of any thread about GitHub code.